**What is Enterprise Frontier Safeguards?**

*I keep seeing "EFS" next to Claude's top models. What is it, and where does the data go?*

Enterprise Frontier Safeguards (EFS) is Zero Data Retention (ZDR) for eligible organizations that use Claude's most capable models. Under EFS, Anthropic doesn't retain your prompts and responses. Encrypted copies of them are made, which are called Sealed Safety Data, and those go to a bucket in your own cloud account.

EFS launched in beta on November 23, 2026, on three platforms: Claude Platform, Claude Platform on AWS, and Claude Models on Google Cloud (Anthropic managed). It is limited to eligible organizations, and the EFS setup guide explains how to get access.